# Sizing worksheet: will this job fit in one script?

Use these questions before asking an agent to process a large batch in Claude Managed Agents with async tools (beta, header `managed-agents-2026-04-01`). In this mode the agent starts scripts, and each script makes tool calls.

**How long does the slowest single call take?**

| Kind of call | Time limit |
| --- | --- |
| `bash` | About 5 minutes |
| MCP tool | About 4 minutes, or about 5 if the MCP server keeps streaming its response |
| Other tools run by `EnvironmentWorker` or the session tool runner | 325 seconds in the latest SDK version |
| Custom tool answered by your code without either helper | None of its own |

Async tools leave limit values as they were, with one exception: the time limit for a call that becomes an MCP Task.

**How much output accumulates in total?** The limits on what a script outputs and on what its calls return are totals for the script's whole life. Many small results add up. Heavy output can also slow the job, since the server can pause scripts when the agent has a lot left unread.

**How much is held in memory at once?** One limit covers all of a thread's open scripts together, counting each script, its data, and its open calls. It can shrink when other threads or sessions use a lot of memory. Past it, the server ends one or more scripts, closes their open calls, and gives the agent an error. The script that crossed the limit is not necessarily among those ended.

**Does the estimate assume parallel work?** Calls can run at the same time, including calls that change the same files, but overlap is not guaranteed for any pair. Estimate the duration for the case in which nothing overlaps.